**The first-transfer permission prompt**

The file transfer permission prompt in Claude Code appears before the first file goes from your computer to each claude.ai connector, apart from Google Drive, Gmail and Microsoft 365. It shows even in auto or `bypassPermissions` permission mode. In `dontAsk` mode that first transfer fails, so approve it while in another permission mode. File transfers are in beta.